**Replies that run longer than the task requires**

When a Claude API cost profile shows the money going to long visible responses, three measures apply, each with its own job. To steer the length and form of a normal reply, the prompt specifies the output shape with an example. To let a reply finish early, a sentinel string is set up as a stop sequence. To catch whatever still runs long, there is a token ceiling on the output, `max_tokens`, which acts as the backstop and not as the main shaping tool.